Async tools on the Claude Messages API let Claude continue working while a slow tool call is still running. One consequence is that Claude can call a risky tool, such as a deploy or a payment, before an approval or a check has passed. Where a step depends on one of those, enforce the requirement in your own code. Don't rely on how Claude reads a tool result to hold the step back.